Everything at Tomás's bookkeeping-software startup goes through one place: paying customers' requests, nightly evals and developers' experiments. The startup is now preparing to offer zero data retention (ZDR) on Claude's Covered Models to eligible customers, and Tomás expects to need several organizations to keep things apart.

One organization can hold it all. Under Legacy ZDR, the platform splits its traffic into three workspaces in the Claude Console:

- **Eligible customers**: requests made for customers the platform has confirmed are eligible for ZDR.
- **All other customers**: requests made for every other customer on Covered Models, with 30-day data retention.
- **Internal**: the company's own usage, such as development, testing and evals.

Tomás's nightly evals and experiments belong in Internal, and each customer's requests go to one of the other two according to eligibility.